# How a Claude API request gets its API version

Every Claude API request runs against a dated API version, such as `2023-06-01` or the newer `2026-10-21`. How that version is chosen depends on whether an Anthropic SDK or your own HTTP code sends the request.

**With an SDK**, the version follows the library. Requests use whichever API version was current when the SDK's major version was released. Moving to `2026-10-21` is therefore a dependency upgrade: you install the first SDK version that uses it. In Python, that is version 2.0.0 of the `anthropic` package. In Ruby, it is version 2.0.0 of the `anthropic` gem.

**Without an SDK**, you name the version yourself in the `anthropic-version` header:

```bash
curl https://api.anthropic.com/v1/messages \
  -H "x-api-key: $ANTHROPIC_API_KEY" \
  -H "anthropic-version: 2026-10-21" \
  -H "content-type: application/json" \
  -d '{
    "model": "claude-opus-5-6",
    "max_tokens": 1024,
    "messages": [{"role": "user", "content": "Hello, Claude"}]
  }'
```

Selecting the version is only the first part of a migration from `2023-06-01`. The full sequence has three steps, done in this order:

1. Switch to `2026-10-21`, through the SDK upgrade or the header.
2. Update your code for each breaking change that affects you, and make the code changes that the new SDK or CLI version needs.
3. Test the integration against `2026-10-21` before you release.

The first two steps belong in one release. The SDK upgrade or header change goes out together with the breaking-change fixes. For example, `2026-10-21` returns a 400 error for a Messages API request that sends `temperature`, so a raw HTTP client that changed its header but still sent that parameter would see those requests rejected.